More than one way to implement a feature, each laid out with clear trade-offs, is what the Feature Dev plugin in the Claude marketplace offers for architecture design. A user therefore has several approaches to compare instead of a single proposal. The agent in the plugin that proposes them is code-architect.